Claude Code sets a different minimum version for each Claude Fable model. Fable 5.2 needs Claude Code 2.1.321 or later. Fable 5.1 needs 2.1.255 or later. Fable 5 needs 2.1.170 or later. An installation at 2.1.321 or above therefore meets the requirement for all three models, while one at 2.1.255 meets it for Fable 5.1 and Fable 5 but not for Fable 5.2.